**IT says we're switching Claude Desktop from our cloud provider to Claude Enterprise. What do I actually have to do? Will I lose my old chats?**

Quit Claude completely, including from the menu bar or system tray, and open it again. It should ask you to sign in to Claude Enterprise. If it opens the way it always has, choose **Log out** from the account menu, then click **Or sign in with Claude.ai** on the welcome screen, and Claude restarts.

Sign in to your company's Claude Enterprise organization on the same computer and in the same Windows, macOS, or Linux user account you used before. Your chats then show up as tasks, along with your sessions, projects, and scheduled tasks. The work in the old cloud provider setup, called Claude (third-party), isn't changed.